A team writing a real-estate listing generator in Python is billed for Claude through Google Cloud Marketplace, and its requests go to `claude.googleapis.com`. One engineer has begun trimming the design to fit what she remembers Vertex AI supporting, and she has imported `AnthropicVertex`.

The host shows that the team is on Claude Models on Google Cloud (Anthropic managed), which Anthropic operates. Vertex AI is a separate offering that Google operates, with its own endpoints, request format and feature set.

The Anthropic-managed platform behaves as the Claude API apart from its documented exceptions, such as unavailable MCP tunnels. Request bodies, streaming, responses and model IDs like `claude-sonnet-5-6` are the Claude API's. Vertex AI's feature limits don't apply, so the trimming is unnecessary. `AnthropicVertex` is also the wrong client; the Python one, in beta, is `AnthropicGoogleCloud`:

```python
from anthropic import AnthropicGoogleCloud

client = AnthropicGoogleCloud()
```